More than 2,000 organizations, including startups and the enterprises NVIDIA, Brex and Coinbase, get AI review of their pull requests from one small North American software company, according to a customer case study published by Anthropic. The reviewing agents work with context from the whole codebase. That company is Greptile, and its co-founder and CEO is Daksh Gupta.